# Model support in the Anthropic C# SDK, February to June 2026

The Anthropic C# SDK, the .NET client library for Claude Platform, added support for new Claude models release by release during the first half of 2026. Knowing which version introduced a model tells a team how far to upgrade before adopting it.

February brought three model-related releases. Version 12.4.0 (2026-02-05) added Claude Opus 4.6 together with adaptive thinking. A week later, 12.5.0 (2026-02-12) enabled fast mode for `claude-opus-4-6`, and 12.6.0 (2026-02-17) added `claude-sonnet-4-6`.

In April, 12.12.0 (2026-04-07) added `claude-mythos-preview`. Version 12.16.0 (2026-04-16) then added `claude-opus-4-7`, and the same release carried token budgets, `user_profiles` and a tool runner in beta.

The June release 12.28.0 (2026-06-09) added two models at once, `claude-mythos-5` and `claude-fable-5`, with support for server-side fallbacks on refusal. Some API providers do not support server-side fallbacks, so 12.28.0 also shipped client-side fallbacks middleware for use with those providers.

Older models were flagged as deprecated over the same months:

| Deprecated model | SDK version | Release date |
|---|---|---|
| `haiku-3` | 12.8.0 | 2026-02-19 |
| Sonnet 4 and Opus 4 | 12.15.0 | 2026-04-14 |
| Claude Opus 4.1 | 12.26.0 | 2026-06-05 |

Set side by side, the two timelines show that additions and deprecations often landed close together. Haiku 3 was deprecated two days after Sonnet 4.6 arrived, Sonnet 4 and Opus 4 were marked deprecated two days before `claude-opus-4-7` was added, and Opus 4.1 was marked deprecated four days before `claude-mythos-5` and `claude-fable-5` gained support.